A planetarium's script-writing agent was given constellation notes as look-only reference material. In one run, its attempt to fix a typo with the `edit` tool was refused, yet a shell one-liner moments later changed the same file. The developer suspects a bug.

This is how memory stores work in the self-hosted sandboxes of Claude Managed Agents (beta). With `access: "read_only"`, local enforcement sits in two tools, `write` and `edit`. Nothing blocks a `bash` command from rewriting a file in the store's directory, and the same goes for a custom tool or an MCP server that you serve from the sandbox.

The planetarium's shared notes are still intact. The worker, the process that downloads the store and syncs it, uploads nothing from a `read_only` store, so the shell edit exists only in that sandbox's copy.